Every client of an interior-design service gets a fresh container in which an agent drafts mood boards and saves notes. To save plumbing, the developer drops each session's token into a folder that all containers mount.

That token is the work secret of Claude Managed Agents self-hosted sandboxes, `ANTHROPIC_WORK_SECRET`. Anthropic issues it per session on the claimed work item. It authorizes two things: posting events for that session, and reading and writing the memory stores attached to it. Memory stores are the persistent files that Anthropic hosts and the SDK worker (Python, TypeScript or Go) copies into the sandbox.

A common folder puts one session's authority within reach of the other containers, and shared volumes are ruled out for this secret, as are container images and logs. The developer should remove the folder and pass each secret solely into the sandbox that serves the matching session.